**Comparison: how each kind of Claude tool fares in token counting**

Whether a tool-using request can be sized before sending depends on the tool. The `messages/count_tokens` method of the Claude API, which reports a request's input tokens in advance, treats the categories differently.

| Request includes | Result from `messages/count_tokens` | Where the token figure comes from |
|---|---|---|
| Client tools | Counted | `input_tokens` in the counting response |
| Advisor tool | Counted for the executor's first sampling call only | `input_tokens` in the counting response |
| Web search, web fetch, code execution, tool search | `invalid_request_error` | `usage` object of the Messages API response |
| MCP servers through the MCP connector | `invalid_request_error` | `usage` object of the Messages API response |

**Client tools.** These are definitions that the developer supplies. In the Python SDK they go to `client.messages.count_tokens` in the form `tools=[{"name": ..., "description": ..., "input_schema": {...}}]`, along with `model` and `messages`. Anthropic's example defines `get_weather` with a required `location` string, asks "What's the weather like in San Francisco?", and measures 403 input tokens on `claude-opus-5-6`.

**The advisor tool.** Among server tools, no other is accepted by the counting endpoint. Because the number stops at the executor's first sampling call, it should not be read as covering any later call.

**Remaining server tools and MCP.** The Messages API accepts these requests even though token counting does not. An application that uses web search, for instance, sends the real request and then reads the tokens used from `usage` in the response.